**I had a private project in the earlier Claude Security. Now that it has moved to the latest version, it's still hidden from everyone else in the organization, right?**

No, its visibility has changed. After the move to the latest version of Claude Security, members who have the "View all projects" permission can see moved projects that were previously private. Anthropic noted this in the Claude changelog entry dated November 23, 2026, which announced that the earlier version was retired and that most projects in Claude Enterprise organizations had moved automatically. To know who can now see your formerly private project, look at which members hold "View all projects".